A chat widget built by Kwame, a freelance developer, has printed Claude's replies piece by piece for months. Last week he gave Claude a tool for booking meeting rooms. Ordinary text still appears live, but nothing shows up while Claude fills in the room and time for a booking.

His loop handles only one kind of event. When a Claude API response is streamed, regular generated text arrives in ContentBlockDelta events. Tool arguments, the JSON values Claude produces for a tool call, need handling for another event type, InputJsonEvent. Code that streams a response with tools has to deal with both.

In Python, Kwame keeps his existing text handling and adds a branch to the loop over `stream`, the streamed response:

```python
for chunk in stream:
    if chunk.type == "input_json":
        print(chunk.partial_json)
```

The `partial_json` property holds one chunk of the tool's arguments.